Dana inherited an Agentforce agent from a colleague who left no documentation. Her manager wants a readable explanation of how it is put together, and she does not yet know which pieces it contains.

The `agentforce-architecture-analyze` skill in the Agentforce ADLC plugin, listed in the Claude marketplace, addresses this. It produces a declared architecture snapshot for one Agentforce agent. The snapshot covers the agent's planner, topics, actions, flows, Apex, prompt templates and NGA plugins. The skill then renders a human-readable architecture document along with Mermaid output.

Its scope is a single agent, which matches Dana's task: she has one agent to explain. The document gives her manager something to read, and the seven kinds of components it covers give Dana a map of what the agent declares.